# Pairing session: a possibly exposed key and a shared project

Two engineers discuss an alert on Claude Models on Google Cloud (Anthropic managed), where they run Claude Managed Agents in beta.

**Priya:** The research agent may have exposed a third-party API key. I revoked Google Cloud access for the account that started it.

**Tomas:** That doesn't stop the session. Send `user.interrupt` by itself. Then rotate the key at the service that issued it.

**Priya:** Done, but the status still says `running`.

**Tomas:** It probably has a workflow run open. An interrupt ends none of those. Send a `user.message` asking the agent to stop them.

**Priya:** At least the billing agent is separate. It has its own workspace.

**Tomas:** In the same Google Cloud project?

**Priya:** Yes.

**Tomas:** Then the two aren't kept apart. An IAM role applies to every workspace in the project, so a role granted for research work covers the billing workspace too.

**Priya:** I thought one workspace per trust level was the recommended setup.

**Tomas:** It's the general Managed Agents approach. You limit each workload to one workspace with a Workload Identity Federation rule enabled only there, or otherwise with an API key scoped to it. On this platform, IAM roles reach across a project's workspaces, so the dividing line has to be the Google Cloud project.

**Priya:** So billing gets a project and research gets another. What about the vaults that hold their credentials?

**Tomas:** They split the same way. Vaults with different trust levels go in separate Google Cloud projects, so the billing vault moves with the billing agent and the research vault stays out of that project.